Update Bundle Credential, the beta Claude API endpoint that changes a Claude Tag Bundle credential, reports its specific errors in `error.details.error_code` of the response body. It can also return the general HTTP errors. The codes with HTTP status 400 are:

- `bundle_attachment_not_supported`
- `bundle_on_call`
- `cmek_not_ruled_out`
- `cmek_operation_unsupported`
- `credential_auth_required`
- `credential_host_not_allowed`
- `credential_host_restricted`
- `credential_limit_exceeded`
- `credential_read_only`